**`target_*` failure reasons for account migrations**

`target_not_enterprise_org`, `target_membership_not_provisioned`, `target_membership_unassigned_no_seats` and `target_became_inactive` are `failure_reasons` values on the `account_migration_failed` activity in the Claude Compliance API. In these names, "target" is the organization that a personal Claude account was migrating into. `target_not_enterprise_org` means the organization's plan does not accept the migration. The two `target_membership_` values both mean the member has no usable seat in the organization. `target_became_inactive` means the organization became inactive before the migration finished.